Anthropic's safeguards are built to match the capabilities of each model. The safeguards for Claude Fable 5.2, Fable 5.1, and Fable 5 are covered in the Claude Help Center article "Why Claude switched models in your conversation with Fable models." Claude Opus models and Claude Sonnet models are documented separately, in "Why Claude switched models in your conversation with Opus models" and "Why Claude switched models in your conversation with Sonnet models."